A gateway service at a furniture retailer builds Claude API requests for several internal teams. Its owner wants a rule for when to attach an opt-in header, so that teams stop guessing.

Most Anthropic-provided tools need no beta header. The exceptions form a short list:

- The advisor tool, `advisor_20260301`, needs `advisor-tool-2026-03-01`.
- The MCP connector, `mcp_toolset`, needs whichever header the platform accepts: `mcp-client-2026-11-21`, `mcp-client-2026-09-15` or `mcp-client-2025-11-20`.
- The earlier computer use version `computer_20251124` needs `computer-use-2025-11-24`.
- The earlier computer use version `computer_20250124` needs `computer-use-2025-01-24`.

The gateway can look at each `type` in the `tools` array and add the matching value to the `anthropic-beta` header. It should key on the full `type` string, since `computer_toolset_20260801` needs no header even though the two earlier computer use versions do.